**Q: What does Opendoor get out of brand.ai?**

David Corns, Chief Marketing Officer at Opendoor, points to fast partner alignment and better working output. He is quoted in Anthropic's case study on brand.ai, a brand management platform powered by Claude: "The Opendoor brand is our most valuable asset. With Brand.AI, we can quickly align partners with our brand standards while driving sharper insights, faster briefs, and stronger ideas." The case study uses his comment as its example of what the platform provides for established brands, which it describes as instant brand alignment.